**Older model, or a cheaper summarizer**

Two needs point away from server-side compaction, the automatic context management recommended for Opus 4.6. A team may be running its agent on an older model, or it may want the conversation summary written by a different and cheaper model than the one doing the task. Either case is a reason to compact in the Anthropic Python SDK (0.74.1 or later) with the `compaction_control` parameter, an approach known as SDK-based compaction. This guidance comes from the Claude Cookbook's compaction recipe published November 24, 2025.